A team lead in Lyon has been reading translated pages on Claude Academy, Anthropic's free learning site. He pastes a French phrase from one of them into Claude, asks it to find the matching tutorial, and gets nothing useful.

The Claude Academy connector, which lets Claude search and read Academy, covers English-language content only. Academy's translated pages aren't searched, so he should give Claude English keywords for the topic.

To keep the results manageable, he can apply two filters. One is the kind of content: course, lesson, tutorial, or use case. The other is the product, which can be Claude, Claude Cowork, Claude Code, the Claude Platform, or another product that Academy covers. Asking for "Academy tutorials for Claude Code," for instance, limits the answer by both kind and product.